Frustrated that Claude Code kept missing one instruction, an indie game developer named Ravi rewrote it in capital letters, then did the same to several others. Now Claude applies one of those rules in places where it was never meant to hold.

Ravi's edits were to CLAUDE.md, the guidance file Claude loads at launch. Words like "IMPORTANT" and "YOU MUST" rarely rescue a rule that Claude keeps missing. Current models follow a plainly worded line, and stacking on emphasis mostly leads Claude to over-apply the rule.

He removes the shouting and picks a remedy by cause. If a rule cannot bend, he makes it a hook, meaning code that runs before Claude takes an action and can block it. If a rule is getting lost, he shortens the file so that fewer lines compete for Claude's attention.